A market-research tool built on the Claude API profiles several competitors for each report. One agent works through them in turn, so the report takes as long as all the profiles added together, although no profile depends on another.

Independent subtasks like these can run concurrently as subagents. A subagent is a separate request with its own context, and it returns only its finding. The application launches one per competitor and passes the findings back to the main agent. The task then waits for the slowest piece instead of the sum of all pieces.

The developer should watch cost alongside time. Subagents can add cost because each reads its own context, and requests sent at the same moment don't share a prompt cache. The change is best judged on the whole report's seconds, quality and cost.